A Bundle's contents, in Claude Tag, means five things: its instructions, repositories, plugins, credentials, and domain entries. The Claude Tag API, which is in beta and limited to Claude Enterprise organizations, can't change these contents for every Bundle. For some Bundles, claude.ai is the only place to make the change, so an API developer needs to ask a person who can change Bundles there.